A budget of 1024 tokens grows to 2048, 4096 and finally 8192 under a doubling retry in the Java SDK's beta tool runner for the Claude API. Each retry resends the unchanged conversation prefix, and the loop breaks if a response is still truncated at the 8192 ceiling. Turns that finish normally must be left alone so that the runner appends them and can exit once Claude stops calling tools. The condition that separates the two cases compares the stop reason with `BetaStopReason.MAX_TOKENS`.

```java
for (BetaMessage message : runner) {
    if (BetaStopReason.MAX_TOKENS.equals(message.stopReason().orElse(null))) {
        long current = runner.params().maxTokens();
        if (current >= 8192) {
            break; // accept the truncated response
        }
        long doubled = Math.min(current * 2, 8192);
        runner.setNextParams(runner.params().toBuilder().maxTokens(doubled).build());
    }
}
```